**Q: I've been writing REST clients for years, so my assumption is that I update a Claude API workspace with PATCH and archive it with DELETE. Correct?**

Not in this API. Updating and archiving a workspace are both `POST` requests, and archiving has its own subpath:

```
GET  /v1/organizations/workspaces/{workspace_id}
POST /v1/organizations/workspaces/{workspace_id}
POST /v1/organizations/workspaces/{workspace_id}/archive
```

Get Workspace is the `GET` call, and it retrieves the workspace named by `{workspace_id}`. Update Workspace is a `POST` to that same path. Archive Workspace is a `POST` to the path with `/archive` appended. Service accounts in the Claude API's Organization endpoints follow the same pattern, with `POST` for updates and a `POST` to `/archive` for archiving.